"First checks" is the section of the On-Call Kit's example `test-failures.md` triage reference that sets out four ordered steps for investigating CI test failures. They are: scope it, build the timeline, run the silent-skip check, and read one failure honestly. The heading carries a stopping rule, which is to stop when the timeline explains the symptom. Like the rest of this file in Anthropic's anthropics/oncall-kit repository, the steps are fictional example content for a team to replace.